A production planner at a fabrication shop has a shared folder where several plant systems drop spreadsheets overnight. One file has a cryptic name, nobody remembers which system writes it, and she wants everything pulled together anyway.

The data-consolidate skill in Anthropic's Claude for Manufacturing plugin handles this in Step 1 of its workflow, called Discover. The skill tells Claude to read the configured export folder and identify each file by two things: its name pattern and its header signature, meaning the columns that its header carries. Claude then says what each file was identified as.

The cryptic file gets reported instead of guessed at. Under the skill's rule, a file that cannot be identified is named and set aside. It is "not silently skipped and not hopefully parsed," so the planner sees which file stayed out of the dataset.